Ilya built a Telegram bridge for Claude Code and hard-coded his bot token in it. Now others want to use it with their own bots.

A channel lets an outside system send messages into a session, and a plugin's `channels` entry can ask each user for the token. His `.claude-plugin/plugin.json` becomes:

```json
{
  "name": "my-plugin",
  "mcpServers": {
    "telegram": {
      "command": "node",
      "args": ["${CLAUDE_PLUGIN_ROOT}/server.js"],
      "env": { "BOT_TOKEN": "${user_config.bot_token}" }
    }
  },
  "channels": [
    {
      "server": "telegram",
      "userConfig": {
        "bot_token": {
          "type": "string",
          "title": "Bot token",
          "description": "Telegram bot token",
          "sensitive": true
        }
      }
    }
  ]
}
```

The entry's `server` must match a key in `mcpServers`, which is `telegram` here. The per-channel `userConfig` takes the same shape as the top-level `userConfig` key, and the MCP server receives the user's value through `${user_config.bot_token}` in its `env`.